Unsure whether your request-building code changes the `system` prompt, `tools`, or earlier messages that Claude `thinking` blocks depend on? Claude Code can investigate from inside that repository, moving through Scope, Find, Measure, Fix, and Report. The investigation is not free, since it sends real Messages API test requests and replays at the model's normal rates, but a cost statement and an approval request come first. Start it with `/claude-api preserved-thinking-migration`, a subcommand of the `claude-api` skill.